Design patent litigation is a subspecialty, so work beyond a first-pass triage belongs with a design patent specialist. That routing rule comes from infringement-triage, a skill in the ip-legal plugin that Anthropic publishes in claude-for-legal. Before handing off, Claude is told to separate features that appear functional (which design patents do not protect) from ornamental ones, to flag total-profit damages under 35 U.S.C. §289, and to flag trade dress as a parallel question. The skill stops at raising these issues and makes no assessment of whether the design is infringed.